A senior developer who reviews everything that enters her team's repository is wary of letting a coding agent add notifications. She has two questions: will it edit files without her seeing, and where do the keys end up? The listing for the OneSignal plugin for Claude Code addresses both. According to the listing, every file change is shown as a diff for the user's approval first, so she can read what would be added or altered as the OneSignal SDK goes in before agreeing to it. The listing also says that secrets stay in environment variables. That matches one of the plugin's requirements, which is a OneSignal REST API key set as an environment variable.